Domain for Anything by WeInc is a plugin listed in the Claude marketplace. It lets a person take a domain they own and point it at something they already use, such as a Notion page, a Linktree, a Shopify store, a booking page, a Google Doc or a page made in Claude. The work happens directly from the chat with Claude, the result is served over secure https, and the user makes one DNS change.